A freelance consultant manages Claude for several clients and wrote a tool that resets Plugin installation settings. It works for a manufacturing client on Claude Enterprise, and he is about to promise the same tool to a startup that uses Claude only through a Claude Console organization.

He should check eligibility first. His tool calls Remove Plugin Installation Setting, `DELETE /v1/organizations/plugins/{plugin_id}/installation_settings/{target}`, which belongs to the Plugins API. The Plugins API is offered solely to Claude Enterprise organizations. Claude Platform (Claude Console) organizations cannot use it, which rules out the startup. Organizations that have HIPAA readiness enabled cannot use it either, so being on Claude Enterprise is not sufficient when that option is turned on. For eligible clients, the tool needs an Admin API key with the `write:plugins` scope.